Two students share a Rust assignment in a systems programming course. Lucía's laptop runs Ubuntu, Henrik's runs Arch Linux, and both want their distribution's own package manager to install the language tooling they will use with Claude Code.

They are setting up for rust-analyzer-lsp, the Rust language server plugin for Claude Code in Anthropic's GitHub repository anthropics/claude-plugins-official. Its README covers installing rust-analyzer on Linux via the package manager, with a different command for each family of distributions.

Lucía uses the Ubuntu/Debian command:

```bash
sudo apt install rust-analyzer
```

Henrik uses the Arch Linux command:

```bash
sudo pacman -S rust-analyzer
```

The package is called `rust-analyzer` in both cases, and both commands run with `sudo`. The README's recommended method is a separate one, `rustup component add rust-analyzer`.